**Q: I'm new to this. How does Claude work out how many seconds a spoken Seedance 2.0 clip should be when it uses the QuickDesign skill?**

It goes by word count. The QuickDesign skill (quickdesign plugin, anthropics/claude-plugins-community) has Claude count the words in the segment's script and compute:

```
raw = words / 2
tight = ceil(raw)
```

The divisor assumes about 2 words per second as a natural speaking pace; the skill notes that 2.5 words per second is faster but still natural. `ceil` rounds up to a whole second. If `tight` is under 4, it is bumped to 4, the lower bound for Seedance 2.0. If it is over 15, the segment doesn't fit and is split into two at a sentence boundary. Otherwise `tight` is the duration, so a 23-word segment gets 12 seconds.